**Disclosing that no legal research tool was connected**

A reviewing lawyer learns that a worker-classification analysis lacked research-tool support from the **Sources:** line of the reviewer note, not from a separate banner at the top. The entry is made when no connector produced results or when none was configured. Citations recalled from training data still carry `[model knowledge — verify]` beside each one. The connectors checked are Westlaw, CourtListener and any research MCP the firm has set up. This step precedes the output and is called the research-connector pre-flight in the worker-classification skill of Anthropic's claude-for-legal repository.